An orchard cooperative's harvest planner reads its prompt from a config file and registers a fresh assistant at the top of every request, so that prompt edits always take effect.

Claude Managed Agents handles edits differently. `agents.create()` is a setup step, done once. Store the returned `agent_id`, load it on each run, and call only `sessions.create()` there. Creating on every invocation piles up orphaned agents and adds create latency for nothing.

When the prompt changes, send `POST /v1/agents/{id}`. An update that changes the agent creates a new version. Running sessions keep their pinned version, and new sessions get the latest unless they pin one for reproducibility:

```
agent: {type: "agent", id, version}
```

If the agent is managed with `ant apply`, edit its file and re-run that command instead, since an update made outside the files makes the next `ant apply` refuse to run.